**Q: We have no AI policy, no past assessments, nothing written down. I figure the ai-governance-legal plugin can't set up a profile for us until we do?**

It can. The `cold-start-interview` skill in Anthropic's ai-governance-legal plugin includes an "I have nothing" path for users with no seed documents, meaning no AI policy, prior impact assessment, vendor agreements, model inventory or tool lists to share. In that case Claude is instructed to set up a baseline practice profile, the configuration file that the plugin's other skills read, from what you said in the interview. It flags every section that rests on your statements rather than on a reviewed document, and tells you that those are the sections to check hardest.